With Enterprise Frontier Safeguards (EFS, beta) on Claude Platform and an Amazon S3 bucket, cleanup of Sealed Safety Data is Anthropic's job. Sealed Safety Data is the encrypted record of prompts, responses, and model reasoning that EFS stores in the customer's bucket. Anthropic deletes an object after all of its contents pass the retention period, which is up to 28 days from the request, so the customer sets up no cleanup. One exception applies: old versions and some objects stay longer.